Assignment restrictions, audit rights (where the team wants them), force majeure and insurance requirements are the standard provisions described as most often absent from a vendor agreement. Claude is asked to put any such gaps in one short list and to keep a second list of terms that beat the team's standard position, since those can be traded when a concession is needed elsewhere. The two lists make up Step 4 of vendor-agreement-review, a skill in the commercial-legal plugin of Anthropic's claude-for-legal repository.